**Removing the streaming header is only half the fix**

A developer adds Claude's computer use toolset to a request that also has custom tools, receives a 400 error, and traces it to the `fine-grained-tool-streaming-2025-05-14` beta header. Deleting the header clears the error, since it cannot accompany `computer_toolset_20260801`. The job is unfinished, though: fine-grained streaming is now off for those custom tools, and the API gives no error to say so. Restoring it means marking every user-defined tool that depends on the feature with `eager_input_streaming: true`.